**How do I get Claude to poke holes in my case answer before I call it final?**

Paste your draft recommendation into the conversation and ask three pointed questions: whether the logic is sound, which assumptions you haven't tested, and what would make it stronger. For a restaurant expansion case, it could read:

```
Here's my draft recommendation for the restaurant expansion case: [paste
your analysis]. Is my logic sound? What assumptions am I making that I
haven't tested? What would make this recommendation stronger?
```

Asked this way, Claude gives specific feedback on logical gaps, weak conclusions, or missing analysis, and you get it while there is still time to revise.